**Why long sessions pile up failures**

The longer a conversation continues after a single early edit, the more failed checks it produces. On Claude Fable 5.1, Opus 5.5+ and other models with preserved thinking, all `thinking` blocks past the edited turn turn stale, meaning their `signature` no longer matches the history sent to the Claude API. Each subsequent request carrying such a block fails once more, with no new edit involved. This repetition is why counting failures per request makes the harm look larger than it is.